Business owners pass their ad performance numbers on to partners and lenders. For that reason Claude is told to keep the ad platform's conversion count and the CRM's count of leads and jobs separate, each labeled by who reported it, and never to publish them merged into one figure. The prohibition is written into the ad-manager skill of Anthropic's Small Business plugin.